A food-truck owner runs an order-queue app on the counter tablet all day. At lunch she logs in on her phone with the same Claude account, and the tablet's next background renewal fails. The developer suspects a storage bug.

The cause is a rule of signing in with Claude, a Beta Service on Claude Platform: a new sign-in can end the person's earlier tokens, including tokens on another device. It applies when both sign-ins have the `offline_access` scope and only sign-in scopes (`openid`, `email`, `profile`, `offline_access`).

The timing has two parts. The earlier refresh token stops working at the code exchange for the new sign-in. The earlier access token stops within a few minutes. The tablet build should expect its renewal to fail after a phone login and ask the owner to sign in again.